Sales staff at a wine importer find raw model ids hard to read when choosing a model in the Claude Office add-in. Benoît, their IT contractor, wants a friendlier name shown for one of the two models on offer.

The manifest key `available_models`, which sets exactly which models the picker shows, accepts two formats. The simple one is comma-separated ids:

```bash
available_models='claude-opus-4-8,claude-sonnet-5'
```

When picker labels matter, the value is a JSON array of ids, `{id, label}` objects, or a mix of both:

```bash
available_models='[{"id":"claude-opus-4-8","label":"Opus 4.8"},"claude-sonnet-5"]'
```

Benoît uses the second form. It gives `claude-opus-4-8` the label "Opus 4.8" and leaves `claude-sonnet-5` as a plain id. In either format the list is an override, so it must name every model users should keep.